Claude Code is described in Anthropic's "The Founder's Playbook: Building an AI-Native Startup" as the agentic coding environment for a team's engineers, meant for writing, testing, or shipping software. It offers direct codebase access, Plan Mode, diffs, git integration, and local, IDE, or sandboxed cloud environments. The guide says a lean team uses it to ship features across a growing codebase, migrate legacy code from the MVP (minimum viable product) days, and move from prototype to production without waiting on more headcount.